**`access_type` in Update User Profile**

`access_type` is an optional body parameter of the Claude API's beta Update User Profile endpoint, `POST /v1/user_profiles/{user_profile_id}`, which edits the record of an entity that a platform serves. It accepts `"application"`, `"passthrough"` or null. If the parameter is present, it replaces the access type stored on the profile. If it is omitted, the stored access type does not change.

```json
{
  "access_type": "passthrough"
}
```